An operations chief receives contract memos with a single rating per issue and cannot tell whether "high" means a legal danger or a practical headache for his team.

The saas-msa-review skill in Anthropic's claude-for-legal repository, part of the commercial-legal plugin, avoids that confusion with dual severity: every SaaS-specific finding Claude reports carries a rating on two axes. The first axis is legal risk, with four levels: 🔴 Critical, 🟠 High, 🟡 Medium and 🟢 Low. The second is business friction, which also has four: 🔴 Blocks deals, 🟠 Slows deals, 🟡 Confuses customers and 🟢 Invisible. A finding on subprocessors or uptime, for example, shows both ratings, so the operations chief can read the commercial effect separately from the legal exposure. The skill refers to the `## Dual severity` heading of the plugin's CLAUDE.md for this scheme.